**Q: We turned effort down on our executor to save money, and advisor consults seem rarer now. Coincidence?**

Likely not. With the Claude API advisor tool (`advisor_20260301`, beta), the executor is the model that performs the task and calls a higher-intelligence advisor model for strategic guidance. Lower effort settings can make the executor call the advisor less often, which matches what you observed.

This is a possible effect and not a fixed rule, so measure it. Compare effort levels using your own models and your own workload, and run each level both with and without the advisor tool. That comparison shows what a given effort setting does to results when the advisor is available and when it is absent.